**Different input counts for the same request**

Input tokens need not match between the model that refused and the model that answered. In an example response from server-side fallback, the Claude API beta that retries refusals, `claude-fable-5` shows 535 input tokens, and the model that replaced it (placeholder `FALLBACK_MODEL_ID`) shows 412:

```json
{
  "type": "fallback_message",
  "model": "FALLBACK_MODEL_ID",
  "input_tokens": 412,
  "output_tokens": 264,
  "cache_read_input_tokens": 0,
  "cache_creation_input_tokens": 0
}
```

Each attempt also has separate `cache_read_input_tokens` and `cache_creation_input_tokens`. Within `usage.iterations`, the declined attempt is typed `message`, and the answering fallback attempt is typed `fallback_message`.